A developer writing a desktop agent wants to show "watching" in the status bar, but cannot tell when a subscription has really started. His workaround is to wait five seconds and assume success.

The MCP Events extension (SEP-3415, created 2026-10-05) gives a definite answer for push delivery. After the client sends `events/stream`, one of two things happens. An invalid subscription (`NotFound`, `Forbidden`, `InvalidParams` or `Unsupported`) gets an immediate JSON-RPC error, and no stream is opened. A valid one is confirmed with `notifications/events/active`, and event notifications follow:

```json
{"jsonrpc":"2.0","method":"notifications/events/active","params":{"cursor":"historyId_99840","truncated":false,"heartbeatMs":15000,"_meta":{"io.modelcontextprotocol/subscriptionId":1}}}
```

The confirmation holds the `cursor` (an opaque position marker), the `truncated` flag that signals skipped events, and the heartbeat interval the server granted. He can drop the timer, show "watching" on this notification, and show a failure on the error.